**When an administrator overrides a skill's scan verdict**

An administrator can allow a version of a skill even though its security scan gave a verdict against it, and the allowance can later be revoked. Both events appear in the Claude compliance activity feed at `GET /v1/compliance/activities`. Which type they carry depends on the skill: one that works as a plugin produces `claude_plugin_security_scan_override_updated`, while other skills produce `claude_skill_security_scan_override_updated`.